The Orion plugin for Claude includes report review among its uses. A user points Claude at a report and gets the notable activity called out, with talking points ready for the next client or team conversation. The plugin, from Orion Advisor Solutions, connects Claude to Orion Connect, Orion's portfolio accounting solution, and to Redtail, Orion's CRM.